The owner of a bicycle repair shop needs the presenter in his promo clip to turn sideways for one segment. His instinct is to describe the whole workshop again, including the workbench, the hanging wheels and the apron, so that nothing gets lost.

QuickDesign's UGC video pipeline, part of the quickdesign plugin in anthropics/claude-plugins-community, advises the opposite for reference-image edits made with the image model nano-banana-2. The prompt should pin identity with one line and then state only the change:

```
Edit @Image1: Same person, same outfit, same setting, same lighting, same props. 3/4 side profile from the right.
```

`@Image1` is the label for the reference image. Another example of a stated change is "looking surprised, eyes wider". Scene tokens that the reference already shows should not be re-listed, because nano-banana-2 re-paints them and accumulates drift. The workbench and wheels are already in the photo, so they stay out of the prompt.